An Owner of one Claude organization cannot use that status to connect a Slack workspace to a different Claude organization. For Claude Tag, which brings Claude into a team's Slack channels, the role has to be held in the organization that will hold the pairing. Within that organization, pairing is reserved for an Owner or the Primary Owner.